**Accepted is not the same as enforced: a comparison for Claude 5.5 and earlier**

A successful call to the Claude API shows that a structured outputs schema was accepted. On Claude Mythos Preview and models versioned 5.5 or lower, it does not show that the output matches every intention behind the schema. The feature's general JSON Schema limitations hold for these models, with three departures, given in the first three rows. The fourth row is a response behavior.

| Schema construct | What the API does | What the output or a later model does |
| --- | --- | --- |
| Keyword outside JSON Schema, such as OpenAPI's `nullable` | Accepts most of them | Models after Claude 5.5 return an error, so avoid relying on it |
| String `enum` or `const` | Accepts | Capitalization can differ, typically at the first letter of a word following a space, in JSON outputs and strict tool use |
| `"$ref": "#"` outside `$defs` and `definitions` | Accepts | Claude can't nest a value there; the result is empty or invalid |
| Optional property listed ahead of a required one | Accepts | Claude can skip it even when the input has a value |

To make the last row concrete, consider `properties` ordered `notes`, `name`, `email`, `age` with `"required": ["name", "email"]`. Claude Fable 5.1 can open with `name` and return:

```json
{"name": "John Smith", "email": "john@example.com", "age": 35}
```

The input contained a note, `notes` is missing, and the request succeeded.

Rows two through four share one property: no error accompanies them. The stop reason `schema_enforcement_failed` is no help either, as these models never return it. Detecting a recased value, an absent property or a bad value at the root reference is left to the calling code.